Before real traffic reaches an Enterprise Frontier Safeguards (EFS, beta) workspace, verify that Anthropic Human Review is really off, keeping in mind that the change may need as long as 2 hours. In the Claude Console, go to the Workspaces page and open the side panel for that workspace. A field there should read **My organization**, and if it doesn't, get in touch with your Anthropic account team first. The field to read is labeled **Case review by**.